**Why shouldn't my Python loop exit on the first `session.status_idle`?**

*Claude Managed Agents (beta), custom tools. It quits while calls are outstanding.*

An idle event with `requires_action` means calls await your answer, so break only on other stop reasons. Here `answer_call` is your function that branches on `evaluated_permission`:

```python
with client.beta.sessions.events.stream(session.id) as stream:
    for event in stream:
        match event.type:
            case "agent.custom_tool_use":
                answer_call(event)
            case "session.status_idle" if event.stop_reason.type != "requires_action":
                break
```

This basic loop has gaps. It handles neither dropped streams nor restarts, and it ignores confirmations for built-in or MCP tools. It also still runs a tool whose call closed during approval, for example after an interrupt or another client's denial. For production, consider the SDK's tool runners in Python, TypeScript, or Go, which reconnect for you.